**Q: I'd like to steer Claude Code on my desktop from my phone. Do I have to open a port or set up port forwarding on my machine so the phone can reach it?**

No. With Remote Control, the Claude Code feature that connects claude.ai/code or the Claude mobile app to a session on your computer, the local session makes only outbound HTTPS requests. It never opens inbound ports on your machine.

When you start Remote Control, the local session registers with the Anthropic API and polls for work. Once you connect from your phone or a browser, the server routes messages between that web or mobile client and your local session over a streaming connection. Your computer does have to stay on, and the `claude` process has to keep running.